**Q: I came across a skill called tech-debt in one of Anthropic's repos. What is it for, and where does it live?**

The tech-debt skill belongs to the Engineering plugin, which Anthropic publishes in its GitHub repository anthropics/knowledge-work-plugins. Its instructions are in the file `engineering/skills/tech-debt/SKILL.md`, under the heading "Tech Debt Management". The skill's stated purpose is to "Systematically identify, categorize, and prioritize technical debt." Those three verbs describe the job: find the debt, sort each item into a category, and rank the items. The Engineering plugin is designed primarily for Cowork, Anthropic's agentic desktop application, and it also works in Claude Code. It installs with these commands:

```bash
claude plugin marketplace add anthropics/knowledge-work-plugins
claude plugin install engineering@knowledge-work-plugins
```